**GoVola: a flight search plugin for Claude**

GoVola is a plugin listed in the Claude marketplace on claude.com. A plugin in this setting is an add-on that a person adds to Claude, and GoVola's listing page carries an "Add to Claude" button for that purpose. Its subject is air travel, and specifically the search for flight offers.

The listing describes the search in three parts. Users can search routes and prices across airlines, compare what they find, and discover what the listing calls "smarter alternatives". Among those alternatives the listing names multi-airline combos, meaning itineraries that combine more than one airline. The stated purpose is to let a traveler pick the option that best fits two constraints, time and budget.

A second claim appears in the headline of the GoVola listing, which reads: "Search for the best flight offers and get refunded if the ticket price drops even after you book". The condition for the refund, as worded there, is a drop in the ticket price, and the listing says that this holds even once the booking has been made. This is the listing's own statement about the service.

Under its Tools heading, the marketplace page for GoVola shows a single entry, `search_flights`. No other tool is named there.